**A quick label from the terminal**

Kenji, a graduate student, runs agent sessions in a self-hosted environment on his department's server. He wants to try tagging one job by hand before writing any program, and he has a shell, a Claude API key and the two IDs.

One curl command does it. Update Work Item is the beta Claude API endpoint that merges changes into the metadata of a work item, the unit of work in a self-hosted environment. With `ENVIRONMENT_ID`, `WORK_ID` and `ANTHROPIC_API_KEY` set, he runs:

```bash
curl https://api.anthropic.com/v1/environments/$ENVIRONMENT_ID/work/$WORK_ID \
    -H 'Content-Type: application/json' \
    -H 'anthropic-version: 2026-10-21' \
    -H 'anthropic-beta: managed-agents-2026-04-01' \
    -H "Authorization: Bearer $ANTHROPIC_API_KEY" \
    -d '{"metadata": {"foo": "string"}}'
```

The body upserts the key `foo` with the value "string". The bearer token must be a Claude API key, because the endpoint rejects the environment key and the work item's `secret`.